# Worked example: a self-hosted Microsoft 365 MCP server in Claude Desktop on 3P

An organization hosts its own remote Microsoft 365 server, which uses one account for everyone. Its `managedMcpServers` entry contains these fields and no `toolPolicy`:

```json
{
  "name": "M365",
  "transport": "http",
  "url": "https://mcp.example.com/m365"
}
```

**Is the server recognized for prompt-free reads?** Claude Desktop normally decides this by the exact `url`, such as `https://mcp.linear.app/mcp`. At another path on that host, or behind the organization's own gateway, read-only tools get the same approval rules as the server's other tools. A self-hosted Microsoft 365 server is the exception. In 20.12914.0 or later it qualifies at any address when `transport` is `http` and `name` is `m365`, `microsoft_365`, `microsoft-365`, or `Microsoft 365`. Letter case is ignored, so `M365` matches.

**What follows for tools?** Up to 23 read-only tools from Anthropic's Microsoft 365 server, including `sharepoint_search`, `chat_message_search`, `outlook_email_search`, and `read_resource`, run in the Claude tab without a prompt while they have no policy entry. Claude can read whatever the single account can read.

**What follows for resources?** If the server also offers resources such as documents, Claude can list and read them in tasks and chats from 20.24353.0. Each list and each read normally needs the user's approval. In tasks that run in **Skip all approvals** mode, Claude doesn't ask unless the wildcard entry is `"ask"`.

**The fix.** Before devices update, the administrator adds a wildcard policy:

```json
{
  "name": "M365",
  "transport": "http",
  "url": "https://mcp.example.com/m365",
  "toolPolicy": { "*": "ask" }
}
```

Claude now asks before listing or reading resources even in tasks that skip all approvals. It also asks before every call to a tool with no entry of its own, which here means every tool on the server.